**Q: I'm new to rolling out AI tools. What do teams that make it stick tend to do right at the start?**

Kate Hostetler, Senior Product Marketing Manager at Miro, gave her answer when Anthropic asked, in a Q&A on Claude Cowork, what patterns she sees in how Miro's teams adopt AI. What teams get right, she said, is starting with a real problem, usually the repetitive one that eats their day. Her reason is that this is where the payoff is obvious and adoption sticks. Her own automations cover that kind of recurring work: triaging Slack and email, prepping for meetings and keeping projects documented, which she said easily saves her several hours a day.